Helm, Helm with a secrets tool, and Docker Compose are the three variants of the steps for switching a Claude Enterprise MCP tunnel install to a new connect token, the credential its tunnel client reads at startup. The plain Helm variant fits when you create the token's Secret yourself. The secrets tool variant fits when a tool writes the token into the Secret. Installs made with Argo CD or `kubectl apply`, Kustomize included, follow the Helm instructions wherever their own tool has none.